**Design note: which release's files get each edit (self-hosted Claude Managed Agents 0.20.0)**

During an upgrade, two sets of files exist: the running release's and the new release's. The default is to edit only the new set. Some changes have to serve both releases.

**New release only**

- *Authorizer version.* A deployment whose own authorization service replaces the built-in roles changes `auth.server/authorizer@v1` to `auth.server/authorizer@v2` in the new settings (`server.config` on Kubernetes). The value can't be shared, because 0.20.0 won't start with `@v1` and the old release accepts nothing else.
- *Migration connection, from 0.17.0 or earlier.* A migration that goes through a pooler in transaction mode fails. Supply a direct connection in `migrate.database.url` (Kubernetes server values file) or `store.migrate_database_url` (Docker Compose). Also confirm that `store.control_database_url` and `store.listen_database_url`, where set, reach the database that `store.database_url` reaches.
- *Container paths, from 0.15.0 or earlier on Compose with your own files or mounts.* Use `/etc/cma-server/` and `/run/cma-server/` in the new `.env`, `compose.config.yaml`, and Compose files. Don't rename host paths, or Docker mounts an empty directory.

**Both releases**

- *Direct database connection.* When replacing PgBouncer transaction mode with a direct connection, point the servers' string (`database.url` on Kubernetes) at the database in both sets of files, so that a rollback also connects directly. Apply it only to the running release, let any restart finish, and start a session as a check.

**Shared by both releases**

- *The authorization service.* Its rules and grants hold the new action names (search the new archive's documentation for `authorizer@v1`) alongside the old ones while a rollback remains possible. Any check on `X-Cma-Extension-Interface`, in the service or its proxy, accepts both versions.